The `runc` RuntimeClass exists in the cluster of a photo printing service, yet the developer hasn't told the sandbox chart anything about it. A RuntimeClass is the Kubernetes object that chooses the runtime and nodes for sandbox pods, and this team uses `runc`, the standard container runtime, because gVisor and Kata won't run on its nodes.

Self-hosted Claude Managed Agents learns the class name from `cma-values.yaml`, the sandbox values file. The developer adds:

```yaml
runtimeClass:
  name: runc
  create: false
```

The `name` value points sandboxes at the class. On Amazon EKS, `create: false` prevents the chart from making its own class. The following step is to install or update the sandbox chart with Helm. The team accepts a known risk: agents' commands share the node's kernel under `runc`, so a kernel flaw can give an agent the node and its pods.